Each time a staff engineer's team starts a task, the coding agent begins with no recollection of earlier work, and the team uses two different agents besides. He asks whether their terminal vendor intends to fix this.

In Anthropic's Warp case study, Warp said its next focus was expanding support for teams using multiple agent harnesses, such as Claude Code and Warp's own, with cross-agent memory. The team planned to add a persistent memory layer to its cloud platform so agents don't start every task from scratch. Suraj Gupta, Warp's Engineering Lead for Agent Quality, said, "We want it to be multi-harness," and added, "Whether you're using Claude Code, our own harness, or another agent platform, your memories carry forward." The engineer should treat this as a stated plan at the time of the case study.